**Q: `claude --continue` gives me my latest Claude Code session, but I want one from earlier in the week. How do I choose?**

`claude --continue` always takes the most recent session in the current directory. To select a session yourself, start Claude Code with the resume flag, which lets you choose from a list:

```bash
claude --resume
```

If you're already inside a running session, there's no need to quit first. Use the `/resume` command there:

```text
/resume
```

Both rely on the fact that Claude Code saves every conversation locally.